An observatory's telescope-booking team builds its Kubernetes manifests with Kustomize and applies them by hand. That includes the components letting Claude reach the observing schedule, which are now due for removal. The shutdown commands they found end in a Helm uninstall that doesn't match their setup.

A Claude Enterprise MCP tunnel stack installed with `kubectl apply`, Kustomize included, follows the Helm instructions wherever it has none of its own. The team drops `helm uninstall` and the `&&` in front of it, which leaves two commands for an install named `mcp-tunnel`:

```bash
kubectl -n mcp-tunnel scale deployment/mcp-tunnel --replicas=0
kubectl -n mcp-tunnel wait --for=delete pod --timeout=330s \
  -l app.kubernetes.io/instance=mcp-tunnel,app.kubernetes.io/component=gateway
```

These stop the pods without completing the job. When the pods are gone, the team finishes the removal by deleting the resources in this install's manifests from the cluster.